New activity reopens a finished turn in the TypeScript reference custom tool loop for Claude Managed Agents (beta): a `user.message`, a `user.define_outcome` or a `session.status_running` event each sets `done` back to false. Pending tool calls are forgotten in three situations, namely the end of a turn, `session.status_terminated` and `session.deleted`. The end of a turn is itself narrowly defined. The session must emit `session.status_idle`, and that event must satisfy `stop_reason.type !== "requires_action"`.